"Save to Apollo" and "Add to a sequence" are the first two next actions offered by the Apollo plugin's enrich-lead skill. Save to Apollo creates the enriched person as a contact through `mcp__claude_ai_Apollo_MCP__apollo_contacts_create`, with this setting:

```
run_dedupe: true
```

Add to a sequence has Claude ask the user which sequence to use and then run the sequence-load flow, the plugin's workflow for loading leads into an outreach sequence.